Claim name mismatch is a Workload Identity Federation failure in which an Anthropic federation rule matches on a claim that the Microsoft Entra token does not contain. Such a rule never passes, and the Azure workload gets no Claude API access token through it. Token version is one source: v1.0 tokens put the client ID in `appid` and not in `azp`. Decode the token and read `ver` to learn whether it is `1.0` or `2.0`.